A logistics company runs all its untrusted code on a container system that its own platform team built. The team wants a route-planning agent to execute scripts there, but its system appears on no vendor's list of integrations, so the developers assume they must migrate first.

No migration is needed. Claude Managed Agents offers self-hosted sandboxes, in beta, which move an agent's tool execution into infrastructure you control while Anthropic keeps running the agent. A worker, the process that runs the tool calls, can be built on any sandboxing platform. Providers such as Modal and Daytona publish guides for their own products, but those providers are not the only options.

On the in-house system, the worker serves a `self_hosted` environment, which acts as a work queue. It claims each queued session, runs the tool calls Claude requests, and posts the results back.